Developers who want to automate more of their document handling are the audience for one entry among the Claude marketplace's plugins. The entry says that it empowers developers to "build smarter, more automated document workflows", and its tagline points to the two things those workflows involve: "Smarter Workflows for Files and Signatures". The extension presented this way is Lumin.